A grant of $1,000 in usage credits per person was offered to eligible new Claude Code and Claude Cowork users whose organizations were on usage-based Claude Enterprise plans. Anthropic published the offer in the Claude changelog on June 2, 2026, listing it under the Enterprise account type and noting that terms applied. The entry was titled "Claude Enterprise per-seat activation credits."